# Troubleshooting: the MCP Inspector CLI fails with `auth_required` in a script

**Symptom.** An unattended run of the MCP Inspector CLI connects to a remote MCP server, and then one request fails with `auth_required`.

**Background.** A server may refuse an individual request in the middle of a session with `401` or `403 insufficient_scope`. The Inspector deals with both while keeping the connection open. If the token expired or was revoked, it parses the `WWW-Authenticate` challenge (`DPoP` and `Bearer` schemes are read alike), runs the OAuth flow again and retries the request. If the token lacks scopes, the Inspector performs step-up authorization: it asks for the scopes already held plus the ones now required, so the replacement token loses nothing.

**Likely cause.** The CLI asks for confirmation before a step-up, and it writes the question to stderr:

```
Proceed with step-up authorization? [y/N]
```

When stdin is not a TTY and nothing arrives on it for 5 seconds, the result is `auth_required`. That outcome differs from an explicit decline.

| What stdin delivers | Result |
| - | - |
| `y` | Step-up continues |
| `N` | Declined |
| EOF with no answer | Declined |
| Non-TTY, silent for 5 seconds | Fails with `auth_required` |

**Fix.** Pipe the answer into the Inspector command, in the form `echo y | ...`. The piped input is accepted provided it ends in a newline or stdin closes afterward.

**Exception.** With enterprise-managed authorization, where the Inspector signs you in through an enterprise identity provider, step-up re-mints the token silently. No prompt appears, so there is nothing to answer.